A triggered Agent Skill on Claude Platform is accessed through bash in up to three ways. Claude first reads `SKILL.md` from the filesystem, which brings the Skill's instructions into the context window. If those instructions reference other files, such as `FORMS.md` or a database schema, further bash commands read them. If the instructions mention executable scripts, Claude runs them through bash and receives only their output, while the script code never enters context.